Open Safety Cases are dealt with ahead of archiving when a platform on Claude Platform deletes an Enterprise Frontier Safeguards (EFS) customer's user profile. Once requests with the profile ID have stopped, the customer responds to each open case, and the platform waits until the cases close. The reason lies in the bucket: archiving a linked workspace detaches it, and a response given after detachment might not be read by Anthropic.